**Q: When I had Claude Code fetch a heavily styled page, it seemed to get a pile of CSS and never reach the article itself. Was that ever fixed?**

Yes, in Claude Code 2.1.105, released April 13, 2026. The `WebFetch` tool, which retrieves web pages, was improved to strip the contents of `<style>` and `<script>` elements from the pages it fetches.

The problem you describe came from the content budget, the limited amount of page content the tool takes in. On CSS-heavy pages, the styling could exhaust that budget before the actual text was reached. With style and script contents removed, CSS-heavy pages no longer used up the budget that way.